**Response has an extra field, no getter. Anthropic Java SDK. How do I read it?**

Call `_additionalProperties()`, with the leading underscore. That is the method the Anthropic Java SDK provides for accessing undocumented response properties, meaning properties the Claude API returns that fall outside its documented shape.

The SDK's typed classes are built for convenient use of the documented API, yet the library also supports undocumented and not yet supported parts of it, and this method covers the response side. For the opposite direction, sending undocumented parameters in a request, use `putAdditionalHeader`, `putAdditionalQueryParam` or `putAdditionalBodyProperty`.